The Outreach plugin for Claude lists 15 tools on its marketplace page at claude.com. Every one of them fetches or searches Outreach data, and together they cover seven kinds of record: Kaia meetings, emails, sequences, prospects, accounts, opportunities and users. Kaia meetings, emails and sequences have one tool each, while prospects, accounts, opportunities and users have three each.